Logs at a music licensing service show "key not found" for every agent sign-in since morning, though nothing was deployed. The authorization server downloads signing keys once at startup and has been running for months.

The cached set has probably gone stale. Agents in Claude Managed Agents sign in with workload authorization grants, short-lived JWTs signed by Anthropic (beta, available by request), and Anthropic rotates the signing keys. A grant's `kid` header names the key that verifies it.

The server needs two refresh triggers: a regular schedule, and any grant whose `kid` it doesn't recognize. The keys live at the `jwks_uri` listed in `/.well-known/openid-configuration` under the customer's issuer URL, and the server fetches them only after the grant's `iss` claim matches an issuer it has stored.